`retry-after` sets the shortest wait for the session tags 503 on the Compliance API local session endpoints, which serve sessions run on users' machines. The error has type `overloaded_error` and means the API cannot read a session's tags:

```text
The tags of one or more sessions can't be read right now. Try again after the number of seconds in the `Retry-After` header.
```

Hold off for at least that many seconds, retry with exponential backoff if it repeats, and keep the `page` cursor where it was.